**Landing on a free personal Claude account after Entra SSO**

Someone signs in through Microsoft Entra ID expecting the company workspace and ends up in a free personal Claude account instead. This can happen when the email from SSO differs from the one SCIM provisioned and organization creation is not restricted, so the person bypasses the organization. If the recommended restriction on organization creation is in place, the same email mismatch stops the person completely, and Claude displays "Account creation is blocked". Both outcomes concern Enterprise plans and Console organizations that use SCIM provisioning.